**Briefing: bringing Claude for Legal to a legal team**

**Subject.** Claude for Legal is Anthropic's set of practice-area plugins, published in the GitHub repository anthropics/claude-for-legal. This note covers installation in Claude Cowork, the plugins for six roles, and the review rule.

**Installation in the desktop app.** A Cowork user installs Claude Desktop from claude.com/download and gets access to Claude Cowork. The remaining instructions are in a video that the repository's QUICKSTART.md links to.

**Who installs what.** Commercial and contracts lawyers take `commercial-legal`, whose first command is `/commercial-legal:review`. Corporate and M&A lawyers use `corporate-legal` and open with `/corporate-legal:diligence-issue-extraction`. For privacy lawyers and DPOs, the plugin is `privacy-legal` and the starting point is `/privacy-legal:use-case-triage`.

Litigators, whether in-house or at a firm, are directed to `litigation-legal` and `/litigation-legal:matter-intake`. Regulatory and compliance counsel begin with `/regulatory-legal:reg-feed-watcher` from the `regulatory-legal` plugin. An AI governance lead installs `ai-governance-legal` and runs `/ai-governance-legal:use-case-triage` first.

**Review rule.** QUICKSTART.md treats everything these plugins produce as a draft for attorney review. It says the plugins flag the points they're unsure about, mark each citation by source, and put a gate in front of anything irreversible. Reviewing, verifying and taking responsibility remain a lawyer's job. The guide's claim is that the plugins make the review faster and do not replace it.